The MCP connector on the Claude API can defer an MCP server's toolset through its `default_config` setting:

```text
default_config: {defer_loading: true}
```

Anthropic tried this with a public GitHub MCP server on an earlier Claude model, and the run cost fell while accuracy stayed the same. Pair the setting with a tool search tool. When the toolset was deferred and the request contained no tool search tool, the server's tools were not called in any run.